Why did a flashcard app's card-fixing script change one version string in spring 2025 without touching any handler code? A developer tidying the repository suspects that someone forgot to add support for new abilities.

Nothing was forgotten. The script uses the text editor tool on Claude Platform, which lets Claude view, create and edit files, and its first two versions had identical capabilities. `text_editor_20241022` was the initial release, on October 22, 2024, with Claude Sonnet 3.5, a model that has since been retired. `text_editor_20250124` was optimized for Claude Sonnet 3.7, and its change log entry of March 13, 2025 marked the introduction of standalone documentation for the tool. A handler written for the first version therefore already covered the second. The command set first changed with `text_editor_20250429` on April 29, 2025, which removed `undo_edit`.